The contents of a Claude organization reveal its type. Members appear in both types, so they don't settle the matter. Service accounts, Developer API keys, and workspaces mark a Claude Console organization, where files, batches, and limits sit in the default workspace and in other workspaces, and those other workspaces also have members. An organization made up of members, chats, projects, and files is a Claude Enterprise organization.